**`x-mcp-header` parameters that have a value**

`x-mcp-header` marks a tool parameter in a Model Context Protocol (MCP) tool's `inputSchema` for mirroring into an `Mcp-Param-{Name}` HTTP header. When a value is provided for that parameter on the Streamable HTTP transport (protocol version 2026-07-28), the client MUST include the header and the server MUST validate that it matches the body. A client that omits the header while the value is in the body is non-conforming, and the server MUST reject its request.